**Q: How do I compare cell type composition across tissue regions after DestVI deconvolution?**

Cluster the spots into regions, average the proportions within each cluster, and plot a heatmap. That is the approach in the spatial transcriptomics reference of the scvi-tools skill, part of the Bio-Research plugin in anthropics/knowledge-work-plugins. Scanpy (`sc`) builds neighbors and runs Leiden at resolution 0.5. The `prop_` columns, which hold DestVI's per-spot cell type proportions, are averaged per Leiden cluster, and seaborn draws the transposed table:

```python
sc.pp.neighbors(adata_spatial)
sc.tl.leiden(adata_spatial, resolution=0.5)

cell_types = adata_sc.obs['cell_type'].unique()
prop_cols = [f'prop_{ct}' for ct in cell_types]
region_props = adata_spatial.obs.groupby('leiden')[prop_cols].mean()

import seaborn as sns
sns.heatmap(region_props.T, annot=True, cmap='viridis')
```

`adata_sc` is the single-cell reference that supplies the cell type names.